**The Interactive tools group on claude.ai and the Claude desktop app**

**Interactive tools** is a group under a connector's **Tool permissions** in claude.ai on the web and in the Claude desktop app. It is where you block, for yourself, the tools that bring a connector's app into your conversations. To reach it:

1. Go to your connectors at https://claude.ai/customize/connectors/yours and select the connector.
2. Under **Tool permissions**, find **Interactive tools**.
3. Select **Blocked** for the whole group or for a single tool.

Claude can't use a blocked tool at all, so requests that relied on it may go unanswered.